A graduate student fills in many forms and is tired of looking up his passport number. He has already allowed Claude to keep sensitive subjects, so he asks it to hold on to the number for next time.

Claude will not store it. The setting "include sensitive topics in memory" lets Claude's memory keep subjects such as health, but Anthropic's announcement of August 25, 2026 says some topics stay out even with that setting turned on. They include sensitive identification numbers (SSN, government ID numbers, etc.), criminal history, immigration status, or anything that violates Anthropic's Acceptable Use Policy (AUP). Anthropic's stated reason is to protect users' safety and privacy. The student is not left guessing, because Claude informs the user when it is unable to update memory to include any of this information.